**Q: My understanding is that resolVI can do differential expression between two cell types itself, straight from the trained model. Right?**

That's right. In the Bio-Research plugin's scvi-tools skill (repository anthropics/knowledge-work-plugins), the spatial transcriptomics reference calls `differential_expression` directly on the trained resolVI model, a spatial gene expression model from `scvi.external`. You pass the AnnData, the `obs` column that holds the groups, and the two groups to compare:

```python
de_results = model.differential_expression(
    adata,
    groupby="resolvi_celltype",
    group1="T_cell",
    group2="Tumor"
)

print(de_results.head(20))
```

The `resolvi_celltype` column holds the labels produced earlier by `model.predict(adata, num_samples=3, soft=False)`. `T_cell` and `Tumor` are example labels, so substitute two cell types that appear in your own data.